**Q: Will prompt caching make Claude write its answers faster?**

No. Prompt caching in the Claude API stores and reuses context in your prompt, so it only affects input processing time. The time Claude takes to generate a response is unaffected. The Claude Cookbook tutorial "Prompt caching through the Claude API" (August 14, 2024, run on claude-sonnet-4-5) attributed most of the latency left after the cache was set up to generating the output. In its multi-turn run, turn 4 had 100.0% of its input reported as cached and still took 9.53 seconds, producing 300 output tokens. To measure what caching saves, ask for a short output, as the tutorial did in its single-turn comparison.